A shipyard's server for Claude Enterprise can't reach `api.anthropic.com`, and the developer considers copying the company's main signing key onto it.

The "Your own CA" option for MCP tunnels fits, but the company certificate authority (CA) must stay out of the deployment. Anyone who can read `data/` (Docker Compose) or the namespace's Secrets (Kubernetes) can read the CA key. In a new, empty directory, create a CA for this tunnel only with OpenSSL 3:

```bash
(umask 077; openssl req -x509 -newkey ec -pkeyopt ec_paramgen_curve:secp384r1 \
  -pkeyopt ec_param_enc:named_curve -nodes -sha384 -days 1825 -keyout ca.key -out ca.crt \
  -config <(printf '%s\n' '[req]' prompt=no distinguished_name=dn x509_extensions=ca \
    '[dn]' 'CN=MCP Tunnel CA' '[ca]' basicConstraints=critical,CA:TRUE,pathlen:0 \
    keyUsage=critical,keyCertSign,cRLSign subjectKeyIdentifier=hash))
```

The command produces an EC `secp384r1` key in `ca.key` and a certificate in `ca.crt`, valid for 1825 days. Next, add the CA to the tunnel together with an Owner (an Owner or Primary Owner in claude.ai).